# Zoning Text, Community Plans, and Tract Metrics in Maryland Community Compass: A Comparison

Maryland Community Compass, the State of Maryland's free neighborhood development data platform, centralizes data insights, funding resources, and support for businesses and communities statewide. It appears in the Claude marketplace and can be added to Claude. Three of its holdings describe a place in different ways.

| | Zoning ordinances | Community plans | Neighborhood metrics |
|---|---|---|---|
| Feature | Site Feasibility | Community Plans | Neighborhood Insights |
| Content | Full ordinance text | Published comprehensive, small-area, and neighborhood plans | Census-tract-level metrics |
| Extent | All 24 county-level jurisdictions and more than 100 municipalities with independent planning authority | More than 150 plans | Dozens of metrics |

Zoning ordinances and community plans are both bodies of text, and their tool names follow a similar pattern of listing, reading, and searching. For zoning, the tools are `list_zoning_jurisdictions`, `list_zoning_sections`, `read_zoning_section`, and `search_zoning_text`, along with `lookup_zoning_and_context`. For plans, they are `list_community_plans`, `read_community_plan`, and `search_community_plan_text`.

A user can search inside any plan in the collection, for instance by asking "what does Baltimore City's comprehensive plan say about affordable housing?" Plan searches come with citation-ready PDF URLs.

Neighborhood Insights differs from the other two because it consists of measurements rather than documents. Poverty, tenure, cost burden, rental vacancy, and permits are among its metrics, and state and county medians are provided so that a tract's figures can be compared with the wider area.